`Environments.Get` retrieves a single Claude Managed Agents (beta) environment by its ID, a string of the form `env_...`. In the Anthropic Go SDK it is called on `client.Beta` with a context, the ID and `anthropic.BetaEnvironmentGetParams{}`, and it returns the environment and an error. Its counterpart for several environments is `List`, which takes the context and `anthropic.BetaEnvironmentListParams{}` with no ID.

```go
env, err := client.Beta.Environments.Get(ctx, environment.ID, anthropic.BetaEnvironmentGetParams{})
if err != nil {
    panic(err)
}
fmt.Println(env.ID)
```